A team whose monitoring or source control product differs from the ones set up in advance can still use Anthropic's Engineering plugin, from the knowledge-work-plugins GitHub repository, by connecting another MCP server in that category. The servers listed in `.mcp.json` are a pre-configured set, and according to the plugin's CONNECTORS.md any MCP server of the matching category will do. This follows from workflows being described by category (source control, CI/CD, monitoring and so on) instead of by product, the design that CONNECTORS.md calls **tool-agnostic**.